Desktop notifications that Claude Code sends from the terminal come in two forms. One can name the session and show how Claude's reply or question begins; such previews are being rolled out gradually. The other is generic text like `Claude is waiting for your input`. The Boolean key `showNotificationPreviews` in `~/.claude.json` picks between them, with `true` (the default) allowing previews and `false` giving the generic text. It needs v2.1.348 or later.